**Why each end customer must be eligible**

If the customers of your product choose for themselves what Claude does, their position resembles having general API access. Claude Platform therefore requires each such end customer to be eligible for Enterprise Frontier Safeguards (EFS) when EFS service to them first begins, and it applies a matching requirement to zero data retention (ZDR) eligibility on certain models. Offerings that hand over this much control, with open-ended instructions and open-ended output, are called promptable offerings.